Dana, an engineering manager, is about to drop the culture fit interview from her team's process. Claude Opus 5.5 built her a signal audit workbook from her hiring export. A signal audit shows which interview criteria actually predict success once base rates (how common success is among all candidates) are considered. The audit suggests that culture fit barely matters, and she has a draft announcement ready.

One check belongs before that change. Dana should pick a single figure from the audit, such as the success rate behind her strongest signal, and recount it by hand from the raw rows in her CSV or XLSX export. If the technical assessment is her strongest signal, she finds the candidates that figure covers, counts how many succeeded, and compares her result with the workbook's number. The screening step stays as it is until that comparison is done.